`pathlib.Path` objects can go straight into the `file` argument of `client.files.upload`, the Claude Files API upload method in the Anthropic Python SDK (0.124.0 or later, no beta header). The SDK reads the file for you, and it does the same for any other `PathLike`.

```python
import anthropic
from pathlib import Path

client = anthropic.Anthropic()
uploaded = client.files.upload(file=Path("report.pdf"))
```

The path form is also async-safe when the client is `AsyncAnthropic`.